`prompts.py` and `tests.yaml` are the two files from which the claude-cookbooks summarization Promptfoo setup imports its material. Prompts come from `prompts.py` and are designed to test various aspects of language model performance. Test cases come from `tests.yaml` and specify the inputs and expected outputs for the evaluations. Test cases could instead be defined directly in `promptfooconfig.yaml`, but this example imports them.